# A conversation about what a plugin host must track

Two engineers were planning a host that loads plugins during sessions with `claude-sonnet-5-6` on the Claude Messages API. Each plugin's tools would arrive as `tool_definition` objects in `tool_addition` blocks, appended in system messages under the `inline-tools-2026-09-15` beta header.

The junior engineer asked whether a session could load plugins without end.

No, her colleague said. Tools defined after the first user message face two caps, checked after any message: no more than 10,000 may be available, and the definitions still available may add up to no more than 4 MB, which is 4,194,304 bytes. Crossing either returns a 400 error with `error.details.error_code` equal to `available_tools_limit_exceeded`.

She suggested setting `defer_loading: true` on most tools to escape the caps.

Deferred tools have a ceiling of their own, he replied. More than 10,000 of them available after any message brings back the same error code, and so does rendered tool text larger than 4,194,304 bytes.

How, then, would the host unload a plugin that a user had finished with?

With a `tool_removal` block for each tool, he said. That block takes a reference such as `{"type": "tool_reference", "name": "db_query"}` and never a full definition. If the user reopens the plugin, the host can re-offer the tool or define it once more.

Her last question was whether anything besides tool counts and sizes needed to live in session state.

Beta headers did. A plugin might define a server tool that requires a beta header of its own, because dated tool types keep theirs. The host should record that header with the session and send it on all later requests in that conversation.